**Checking an agent's input and final answer with the Claude Agent SDK**

Suppose an expense agent must reject any message with no dollar amount and must have its answer checked afterward. With the Claude Agent SDK in Python, the app's run function calls an ordinary function ahead of the loop and another on `ResultMessage.result`, so nothing is attached to a framework object. The input check can instead be a `UserPromptSubmit` hook. These checks take the place of the OpenAI Agents SDK's `@input_guardrail` and `@output_guardrail`, respectively.